Before Claude can turn a blog post into multi-channel copy that reads like its author, it needs access to the post and to examples of past writing. When the original document, a communication style guide and previous work live in Google Drive, the way to provide that access on Claude.ai is to enable the Google Drive connector. Claude Academy lists this connection as required context for repurposing content, and once it is in place Claude can study the files to match the writing style.